"Widgets sold 10 units in March. Push widgets hard in May because March worked." That reasoning credits marketing for a sales peak that seasonal demand may explain, and acting on it can spend creative energy on a slow mover that sold well only once. A better response first asks whether March was seasonal or a one-off. If seasonal, plan for next March; if one-off, don't over-index on it. This guidance for Claude comes from the correlation-versus-causation gotcha in the content-strategy skill of Anthropic's Small Business plugin.